Server-managed settings are Claude Code policies that a Claude Enterprise organization delivers without MDM (mobile device management). An Owner or Primary Owner defines them in the admin console under Organization settings > Claude Code > Managed settings. Each Claude Code client signed in to the organization fetches them automatically at startup and then polls hourly for updates. They are the right choice when an organization has no device management infrastructure or has users on unmanaged devices.